**Short-answer practice: identities, keys and policy exceptions in EFS storage on Amazon S3**

These questions concern customer-owned storage on Amazon S3 for Enterprise Frontier Safeguards (EFS), which is in beta. "The setup's roles" are the IAM roles created in the AWS account that holds your bucket.

**1. Which calls cross from Anthropic's AWS account into yours, and who makes them?**
`sts:AssumeRole` and `sts:SetSourceIdentity`. They come from IAM roles whose names begin with `anthropic-storage-broker-` or `anthropic-review-broker-`, and they target the setup's roles alone. The setup files grant Anthropic's callers nothing further.

**2. Under which identity does Anthropic's work in Amazon S3 and AWS KMS run?**
Under the setup's roles, which are principals in your own AWS account.

**3. Can such a role decrypt by calling AWS KMS directly?**
No. The `kms:ViaService` condition on `kms:Decrypt` and `kms:GenerateDataKey` names Amazon S3 in the bucket's region, so encryption and decryption with the key happen only through Amazon S3. The KMS permissions also reach no key other than the one the setup file creates for the bucket.

**4. An AWS organization policy blocks Anthropic. Is an exception limited to the two STS calls sufficient?**
It should be. However, Anthropic has seen **Test setup**, the check in the Claude Console's **Connect storage** dialog, pass only with the account-wide exception.

**5. A narrow exception is in place and Test setup passes. What remains unproven?**
Coverage of `anthropic-review-broker-`. The test never tries the `review` role, so its result says nothing about that prefix.